**Nightly and hotfix jobs that look identical**

A farm cooperative publishes its crop-scheduling plugin from two jobs, a nightly build and a manual hotfix, and both use one API key. Every build carries the same note, "automated update". After a dropped connection, neither job can tell whether the newest version is its own.

In the Plugins API on Claude Platform, the first ownership test is whether a version's `created_by` is an `api_actor` with your key's `api_key_id`. When several runs share the key, that test matches all of them, and when you do not know the ID, you cannot apply it. In both cases, also compare the version's `release_notes` with the value that you uploaded.

The comparison works only if each build has its own `release_notes` value, so the cooperative replaces the fixed phrase with text such as "hotfix build 212".